A CRM administrator at an events company wants to know whether a sales assistant in chat can work with the structure of her data, such as new record types, their fields, and the choices within a field. She checks what is available before rolling anything out.

The Unify plugin for Claude, which finds, enriches, and sequences prospects, lists nine tools for objects and their attributes on its Claude marketplace page. They fall into three levels, each with create, get, and delete.

For objects: `create_object`, `get_object`, and `delete_object`.

For object attributes: `create_object_attribute`, `get_object_attribute`, and `delete_object_attribute`.

For attribute options: `create_object_attribute_option`, `get_object_attribute_option`, and `delete_object_attribute_option`.

The marketplace page gives these tools by name only, without parameters. From the names, she can see that the same three actions are covered at all three levels.